**Which wording holds tool calls back?**

The boundary between calling a tool and replying directly can be steered toward restraint as well as toward more calls. For an assistant built on Claude Opus 5.6 through the Claude API that should stay conservative about triggering its tools, the place to steer is the system prompt, and an instruction such as this one does it:

```text
Use your judgment about whether to call a tool or respond directly.
```